Which lapsed customers are the most winnable? Those who wrote a negative review and afterwards stopped ordering, because they have already said exactly what went wrong and the business knows what to fix. Such customers go to the top of the quiet-customer list however much or little they spent. This pairing of a bad review with halted orders is called the strongest signal in churn-signals.md, a reference file of the review-reputation skill in Anthropic's Small Business plugin.